Marco writes automation scripts for a software consultancy. His plan is a nightly job that copies each grant of access to a colleague's add-on into a database, keyed by the grant's identifier, and then removes the grants that look stale.

Two properties of the beta organization Plugins API on the Claude Platform stand in the way. Plugin shares, returned as `BetaPluginShare` objects, each record one share given by the owner of a member-owned Plugin. They are read-only in this API, so the job can read them but cannot change or remove them through it. They also have no ID of their own, so there is no share identifier for Marco to use as his database key.

The reading part of the job still works through the List Plugin Shares endpoint:

```
GET /v1/organizations/plugins/{plugin_id}/shares
```